A calligraphy practice program is being tested by an agent, and the developer's validator throws away any request that arrives without arguments, on the theory that it must be malformed. Screen captures and pen-down events vanish as a result.

Those requests are valid. In the Claude API's `computer_toolset_20260801` computer use toolset, four member tools take an empty `input` of `{}`:

- `screenshot` captures the full display and returns it as an image.
- `cursor_position` reports the cursor's current `[x, y]` as text.
- `left_mouse_down` presses the left button at the current cursor position.
- `left_mouse_up` releases it there.

The two button members carry no coordinate, so the cursor is placed first with `mouse_move`.

```json
{
  "type": "tool_use",
  "id": "toolu_01Ekh3vqB6yTs2mNc4Rw8pLd",
  "name": "cursor_position",
  "toolset_name": "computer",
  "input": {}
}
```

This call is answered with a short text result in screenshot pixels, such as `X=512, Y=384`.